**Some of my eval cases include an image, and I have extra debug info per case. Is there anywhere to put those so the hill-climbing report shows them?**

Yes. Rows in `results.jsonl`, the per-case file used when hill-climbing a Claude app, support two optional keys for this.

`attachments` is a list whose items have the shape `{kind: "image"|"file"|"url", ref, alt?}`. They are shown next to the prompt, and `alt` may be omitted. Keep file `ref` values relative to the flow root, the working directory for the loop.

`meta` takes any dict you like and surfaces it in the transcript header, which suits your debug info.

The full viewer renders the artifacts themselves. The lite report doesn't, so there you open the referenced files directly.